A backend engineer at a logistics firm runs a Model Context Protocol (MCP) server over the Streamable HTTP transport. His code reads a session header on every call and returns a different set of tools depending on which connection is asking. While porting the server to specification revision 2026-07-28, he looks for that header and cannot find it.

Revision 2026-07-28 removed protocol-level sessions and the `Mcp-Session-Id` header from Streamable HTTP, a change tracked as SEP-2567. Along with that, the list endpoints `tools/list`, `resources/list` and `prompts/list` stopped varying per connection. To target this revision, he drops the code that reads `Mcp-Session-Id` and stops tailoring those three lists to individual connections. Where his server still needs to remember something between calls, it mints an explicit handle and accepts it back as an ordinary tool argument.